When retries with exponential backoff keep meeting an overloaded service, an application calling the Claude API can send its requests to another model. A tagging tool, for example, might switch models during a stretch of 529 `overloaded_error` responses, which are caused by high API demand or reached service capacity. The model to look at for this purpose is Haiku, since it is often less loaded.